**Q: We wrap every Claude call in try/catch and count on SDK retries. On Claude Sonnet 5.6 we got a result that didn't fit our JSON schema, yet nothing was thrown and the batch marked it as a success. How?**

On Claude Opus 5.6 and Claude Sonnet 5.6, when structured output (a response held to your JSON schema) never matches the schema, the Claude API returns HTTP 200 with this stop reason:

```json
{"stop_reason": "schema_enforcement_failed"}
```

That response is billed. In a batch, the request is reported as `succeeded`. The SDKs neither retry it nor raise an API error, so a handler that catches API errors never fires. Your code has to read `stop_reason` on each response, including every batch result marked `succeeded`, and treat this value as a failure.